**Forum thread: "How do I hand my agent a customer's crash report and a goal together?"**

**Question.** I use Claude Managed Agents (beta). My outcome description just says "fixes the reported bug", and the crash report differs on every run. I tried putting the report in a second `user.define_outcome` inside `initial_events` and got a 400. Where does it belong?

**Accepted answer.** The 400 is expected. `initial_events` is the array that seeds a session at creation, and it holds at most one `user.define_outcome`. A second one rejects the entire create. The same happens if the outcome lacks a `rubric`, the Markdown list of explicit, independently gradeable criteria that every outcome must carry, so check that as well.

Your crash report is input, and it belongs in a `user.message`. Build a single `initial_events` array in this order:

1. the `user.message` containing the report;
2. the `user.define_outcome` with your description and rubric.

Keep both in that one array, message first.

Your case is the only exception to the usual rule, so do not copy the pattern everywhere. Normally the agent starts working the moment it receives the outcome and treats `description` as its task, so an extra kickoff message should not be sent. An outcome such as "Build a DCF model for Costco in .xlsx" is self-contained and goes alone. A message is added only when the wording is general and depends on material that the description does not contain.

**Reply from the asker.** So seeding changes none of the event's rules?

**Follow-up.** Correct. It is the same event under the same rules, and it saves a round trip.